The error `fatal: transport 'file' not allowed` or `fatal: transport 'git' not allowed` from a `checkout` or `post-session` hook means that the script tried to clone, fetch or push through a local path, a `file://` URL or a `git://` URL. Claude Code self-hosted runners (Team and Enterprise public beta) permit only HTTPS, HTTP and SSH in these hooks from v2.1.280 on. The limit comes from `GIT_ALLOW_PROTOCOL`, set to `https:http:ssh`; a value you define in the runner's environment is left as you set it.